# Worked example: starting, resuming and stopping a Claude Code teammate

Priya runs a Claude Code agent team, in which her lead session coordinates a teammate named `researcher` that is spawned from a subagent definition. She meets three errors.

**Starting.** Her lead has command-line deny rules, and her teammates open in split panes. Claude Code passes such rules on the teammate's own command line, and the teammate would read one of them differently, so it isn't started. The error says the rule `cannot be handed to a teammate intact` and suggests removing it or moving it to `permissions.deny` in settings. Priya instead runs `/config` in the lead and sets **Teammate mode** to `in-process`. Had the row said `overridden` while already showing `in-process`, she would have cycled through the values back to it. She asks Claude to start `researcher` again, and it runs under the lead's live deny rules.

**Resuming.** Later the teammate has stopped, and Claude messages it. Claude Code brings it back, but after the resume report the lead's tool result says `Its agent definition was not restored` and gives the reason: an untrusted folder. Priya finds the folder in the `--debug` log, runs `claude` there, and accepts the trust dialog. She leaves the lead running, because the definition is re-applied the next time the teammate is brought back.

**Stopping.** The lead sends a shutdown approval and receives `Only a teammate can approve a shutdown request, and this session is not running as one.` Nothing was sent or shut down, since the teammate must receive a `shutdown_request` and approve it itself. The turn continued, so Priya checks her interactive lead session for `researcher has shut down.` Not finding it, she types `Ask the researcher teammate to shut down`.